Two waves of worker queries is what a raised goal gets in `/math-proof:siege`, the math-proof plugin's multi-round skill, to show it is getting nearer. Counting begins with the wave sent in the round that made the raise. If neither wave produces a proof or a fresh route toward one, the judge planning the rounds returns at its next step to the goal it had already proved and concludes there. The judge may also skip raising altogether and finish on the proved result when no clearly more significant statement seems attainable, since the plan brief calls raising "a judgment, not a duty."